# How to set up Claude Tag on-call for Slack incidents

Claude Tag on-call, which adds Claude to incident response in Slack, is available on the Team and Enterprise plans. On the Team plan any member of the organization can run these steps, although a change affecting the whole organization is saved only when the member's account has permission to make it. On the Enterprise plan, setup needs an Owner or a Claude Tag admin.

1. **Open the page.** Visit `claude.ai/oncall`, or open **Code** in claude.ai and click **On-call** in the sidebar. You are looking at the single on-call that your whole organization shares, so everyone else with access sees identical settings.
2. **Work through the setup cards.** They cover what Claude needs for incidents, such as connecting monitoring and alerting tools, granting repositories, and choosing Slack channels.
3. **Tell Claude where to work.** Pick channels directly, set a channel-name prefix (the opening part of a channel name, like `incident-`), or do both. Adding at least one channel or prefix is the only required step.
4. **Add private channels from Slack.** Type this in the private channel itself:

   ```
   /invite @Claude
   ```

   The same command brings Claude into a channel that matches your prefix but that Claude didn't join.
5. **Finish.** Click **Done** at the top of the page to leave setup.

If you would prefer a conversation to the cards, click **Chat to set up on-call**. Claude interviews you about how your team handles incidents and configures the on-call from what you say.